Suppose you want a Claude Code session to leave neither a transcript nor prompt history behind, since both are stored unencrypted. One switch covers this whether the session is interactive, started with `-p`, or driven by the Agent SDK: set the environment variable `CLAUDE_CODE_SKIP_PROMPT_HISTORY`. Expect a few files to be written anyway. Debug logs are one case, and they continue to be saved for as long as debug logging is turned on.